**Q: We map the points Claude returns back onto the original floor-plan scan. If our scaling math were wrong for Claude Sonnet 5.6, the API would complain, wouldn't it?**

It wouldn't. Rescaling with outdated limits can give wrong coordinates with no error, so you have to check the numbers yourself.

Code that rescales point or bounding-box coordinates for Claude Sonnet 5.6 needs that model's limits for each image: 2,576 pixels on the long edge and 4,784 visual tokens. Code written for Claude Sonnet 4.6, Sonnet 4.5, Sonnet 4 or Haiku 4.5 would have used 1,568 pixels and 1,568 visual tokens. Update both values when you migrate from one of those models, since the pixel limit and the visual token limit both changed.